Payroll at a small print shop has jumped well above the previous two weeks, and the owner wants to know why before she pays it. She does not want a long analysis, and she does not want a guess dressed up as an answer.

The payroll-prep skill in Anthropic's Small Business plugin puts a variance line on its run sheet, the document an owner reads before approving payroll. Any move over 10% from the prior pay period gets one sentence naming the driver, meaning the thing that caused the change. The skill's sample wording reads:

> Up USD 880 from last period. Dee's first full week accounts for USD 640 of it; the rest is Marcus's overtime on the Maple St callback.

If the data does not reveal what drove the print shop's change, the skill tells Claude to say that instead of offering a theory.